**How to Handle Policy Tasks with the Zscaler Plugin's Slash Commands**

The Zscaler plugin for Claude, found at claude.com/marketplace/plugins/zscaler, manages the Zscaler cloud security platform. According to its listing, it is used to create and manage policies, audit security configurations, troubleshoot connectivity, and investigate incidents. Three of its slash commands deal directly with policy in two Zscaler products: ZIA, which covers internet access, and ZPA, which covers private access.

**To find out whether someone can reach a URL,** use:

```
/check-access
```

This command checks whether a user or a group can access a specific URL via ZIA policies.

**To review SSL inspection,** use:

```
/audit-ssl
```

It audits ZIA SSL inspection rules. The rules are listed by their action, which is one of `INSPECT`, `DO_NOT_INSPECT`, `DO_NOT_DECRYPT`, or `BLOCK`. The command also identifies bypasses and assesses risk.

**To add a rule governing access to an application,** use:

```
/create-access-rule
```

This one works in ZPA rather than ZIA. It creates a ZPA access policy rule with v2 conditions for application access control.

When choosing among the three, start with the product and the type of task. A question about URL access or SSL inspection belongs to ZIA and calls for a check or an audit. A request for a new access policy rule on an application belongs to ZPA and calls for `/create-access-rule`.